User-by-user blocking of long-term bearer tokens (Amazon Bedrock API keys for calling Claude without signing requests) has a gap that reopens with each token generated later. A Deny policy attached to a single IAM user covers that user alone, while a later token may be tied to an IAM user that never received the policy. The cause is the Amazon Bedrock console, which creates a new IAM user for every long-term token. A service control policy (SCP) on an AWS Organizations member account avoids the gap by also covering new users.